**Authorization URL and Token URL**

**Authorization URL** and **Token URL** are OAuth fields on a Claude Desktop managed MCP server that is set to **Bring your own client**. They let an administrator enter the identity provider's two endpoints by hand when the provider publishes no discovery document. Both values are HTTPS endpoints, and they are always entered as a pair, never one alone. The two fields are hidden while either **Tenant ID** or **Authorization server** has a value.